**Keeping project output where Claude can follow it**

Once output left Claude for another tool, Claude lacked live access to follow how the work progressed or changed, and according to Anthropic this move often happened on projects. Anthropic's answer was to let documents, boards, sheets, and dashboards stay in Claude with team access for joint editing, while still allowing outputs to go directly into partner tools when users are ready to continue there. That was the company's stated reason for the November 10, 2026 launch of Claude Whiteboards, Claude Sheets, and Claude Data.